Uninstalling the Slack app from one workspace and removing the organization-wide installation from an Enterprise Grid sound alike, but only the first deletes transcripts. Three other actions have the same deleting effect: disconnecting the workspace or Enterprise Grid, deleting the channel in Slack, and taking the channel out of Claude Tag (except for what a channel removal leaves behind). The transcripts at stake are those of Claude Tag sessions, which Claude Enterprise organizations read through the Compliance API.